An IT administrator at a research lab, Farid, uses Claude through Google Cloud (Anthropic managed) and has the `gcloud` tool on his laptop. He wants to stop span deliveries to a collector that is being rebuilt, and he is stuck on what credential the request should carry.

The request goes to the Update a Telemetry Destination endpoint, which changes a telemetry destination, meaning an OTLP/HTTP endpoint that receives OpenTelemetry spans. The curl example for Google Cloud (Anthropic managed) authenticates with a bearer token from Application Default Credentials, generated inline:

```bash
-H "Authorization: Bearer $(gcloud auth application-default print-access-token)"
```

The shell runs the `gcloud` command and places the token it prints into the `Authorization` header. The direct Claude API example puts `$ANTHROPIC_API_KEY` in that position instead. Farid sends `{"state": {"type": "disabled"}}` as the body, knowing that spans produced while the destination is disabled aren't delivered later.